Jobs at a city clerk's office change weekly: council minutes, then zoning comments, then budget PDFs. The lone developer dreads creating a worker agent for every document type and guessing how many to launch.

Neither chore is needed with dynamic workflows in Claude Managed Agents (beta), where the agent writes a workflow and runs a large job across many agents. The `workflows.predefined_agents` list in the `multiagent_20261001` block is optional. With no list, the workflow defines every agent that it runs, supplying each one's system prompt, and those agents use the session agent's model. The server creates session threads for the run as the workflow needs them.

The developer describes the work in a `user.message` and adds a `system` prompt line saying which jobs call for a run and which small ones the agent should handle alone.